**Native Rust-based fuzzy finder (Claude Code 2.0.34)**

The native Rust-based fuzzy finder is what Claude Code 2.0.34 used to improve the performance of file path suggestions. That version of Anthropic's agentic coding tool carried one further change, in the VS Code extension: a new setting to configure the initial permission mode for new conversations.